Claude Mythos 5 has a base price of $10 per million input tokens and $50 per million output tokens, written as $10 / MTok and $50 / MTok. Requests sent through the Batch API receive a 50% discount, which applies to input and output alike. The model is available only to organizations verified through Anthropic's verification programs.